`UserMessageParam` represents a user turn in a Claude API request built with the Anthropic C# SDK. It goes into the `Messages` list of a `MessageCreateParams`, next to `Model` and `MaxTokens`, and the finished object is passed to `client.Messages.Create`, which is awaited. Both types live in `Anthropic.Models.Messages`. This example sends one question to Claude Opus 5.6.

```csharp
using Anthropic;
using Anthropic.Models.Messages;

AnthropicClient client = new();

var parameters = new MessageCreateParams
{
    Model = "claude-opus-5-6",
    MaxTokens = 16000,
    Messages = [new UserMessageParam { Content = "What is the capital of France?" }]
};
var response = await client.Messages.Create(parameters);
```